**The results helper and its assumptions**

In a Python loop for Claude async tools on the Messages API, results of background calls arrive at irregular times, and one small function decides where they land in the history. Anthropic's tutorial version is short:

```python
def add_results(results: list[ToolResultBlockParam]) -> None:
    if last_results:
        messages.pop()
    for result in results:
        last_results[result["tool_use_id"]] = result
    messages.append({"role": "user", "content": list(last_results.values())})
```

`last_results` holds the results that no response from Claude has followed yet. When it isn't empty, the helper removes the last message and rebuilds it from results alone. Two assumptions are built in.

*The last message contains nothing but results.* The tutorial sends one user message, at the start. If text from a second user message were placed in the last message, a rebuild would not include it. An application that accepts more messages keeps the user's text in separate storage and lets the helper assemble each `user` message, with the tool results first and the text after them. Such an application also stops waiting as soon as the user writes, whether the loop is holding a `wait` call unanswered or idling after Claude ended its turn.

*Only finished calls produce later results.* The tutorial sends no progress updates, meaning new output from a call that is still running. Adding them changes two places. The code that waits for and collects results has to react to new output as well as to finished calls. The helper, for its part, has to distinguish a call's first running result from a progress update, and `status` can't settle that because it is the same in both. When the helper skips an update, the application keeps the output and sends no request.